Diego supports a sales training team and wants his Linux bot to notice when trainees' camera or microphone status changes and when someone starts presenting. He assumes all three notifications look alike, and they do not quite.

The Zoom Video SDK's main delegate, `IZoomVideoSDKDelegate`, reports media status through three callbacks, shown in the Zoom plugin's Video SDK Linux guide in Anthropic's knowledge-work-plugins repository:

```cpp
virtual void onUserVideoStatusChanged(IZoomVideoSDKVideoHelper*, IVideoSDKVector<IZoomVideoSDKUser*>*) override { }
virtual void onUserAudioStatusChanged(IZoomVideoSDKAudioHelper*, IVideoSDKVector<IZoomVideoSDKUser*>*) override { }
virtual void onUserShareStatusChanged(IZoomVideoSDKShareHelper*, IZoomVideoSDKUser*, IZoomVideoSDKShareAction*) override { }
```

The video and audio callbacks each pass the matching helper and a vector of users. The share callback differs: it passes the share helper, a single user and an `IZoomVideoSDKShareAction*`. Diego's handler for presenting therefore works with one user at a time.